Calling the Claude Enterprise Plugins API over raw HTTP, with neither the SDK nor the `ant` CLI, means setting the request headers by hand. The Enterprise Admin API key travels in `x-api-key`, and the API version is given as `anthropic-version: 2026-10-21`. A third header is added when the body is JSON, namely `content-type: application/json`.